The 10x Genomics integration has two setup roles on Claude Team and Enterprise plans. For an Organization Owner, setup means making the desktop extension available to the organization. For each individual user, setup means installing the extension from inside the Claude Desktop App. The Owner's step concerns availability, so members still carry out the installation themselves afterward.